**What a misspelled key does to an MCP Inspector load scenario**

Writing `"argument"` where a scenario step expects `args` stops the load test before any connection is opened. The MCP Inspector accepts only the defined step keys (`method`, `tool`, `uri`, `prompt`, `args`, `meta`, `weight` and `name`) and treats any other as an error, which keeps the typo from producing calls with no arguments. The exit code is `1` and the error name is `load_scenario_invalid`, the same result as for any other fault in the file given to `--load-scenario`.